**What to bring when setting up the law-student plugin**

A student preparing to set up Anthropic's claude-for-legal law-student plugin can gather old outlines and flashcard decks, graded essays, papers and practice exams, syllabi, casebooks, past exams, MBE (Multistate Bar Examination) question sets with answer explanations, bar prep course outlines, a professor's remarks on emphasis and study group work they trust. These fall under four headings: outlines, graded work, exam prep materials and class specifics. The `/law-student:cold-start-interview` skill goes through the headings after a single opening ask: "Paste or link anything you've got".